# Five mistaken beliefs about the Anthropic Go SDK, corrected

**"A typed library can only reach documented endpoints."** The types cover the documented Claude API, but the client also has `client.Get`, `client.Post` and methods for other HTTP verbs. A line such as `err := client.Post(context.Background(), "/unspecified", params, &result)` calls an undocumented path, and the request options on the client, retries among them, still apply.

**"A body field that has no struct member cannot be sent."** The request option `option.WithJSONSet` adds it. The first argument is a path in sjson syntax and the second is the value:

```go
option.WithJSONSet("some.json.path", map[string]string{"my": "object"})
```

**"Changing a header means building a second client."** Giving `option.WithHeader("X-Some-Header", "custom_header_info")` to `anthropic.NewClient()` puts the header on all of that client's requests. One call can still differ: pass `option.WithHeader("X-Some-Header", "some_other_custom_header_info")` to `client.Messages.New()`, and that value replaces the client's for the request.

**"Amazon Bedrock has a single setup."** The package is always `github.com/anthropics/anthropic-sdk-go/v2/bedrock`, but the endpoint decides the function. `bedrock.NewMantleClient` serves `bedrock-mantle` and streams over SSE. The `bedrock-runtime` endpoint, which is the `InvokeModel` API, uses `bedrock.WithLoadDefaultConfig(ctx)` or `bedrock.WithConfig(cfg)`.

**"Anthropic's `aws` package cannot sit beside the AWS SDK's."** Both import paths end in `aws`, and an alias settles the clash with `github.com/aws/aws-sdk-go-v2/aws`. The package for Claude Platform on AWS, which is available in beta, is imported this way:

```go
import anthropicaws "github.com/anthropics/anthropic-sdk-go/v2/aws"
```